**Hand-corrected proofs in the output folder**

An ebook publisher's typesetting agent, running on Claude Opus 5.6 through the Claude API, rebuilds whole books slowly. Editors sometimes save hand-corrected proofs beside generated files, so the developer fears that telling the agent to hurry will get the folder cleared.

Anthropic's slow-command reminder, sent as a system message after a command exceeds 15 seconds (once per minute at most), ends with lines that preserve the model's ordinary care:

```text
Before deleting something you didn't create, look at what it contains, and ask first if it holds anything the user didn't mention. Still ask for authorization when you normally would, and keep working if the user asked you to.
```

Under these lines the agent is to inspect a folder it did not make and ask when unmentioned proofs turn up. Its usual authorization requests remain, and a user's instruction to keep going still stands. The developer sends the reminder whole, closing lines included.